**Locating the Gusto payroll run to stage**

A pay period still in progress will not show up in Gusto's default payroll listing, which reaches back six months and stops at periods ending today. Anthropic's small-business plugin works around this by widening the request: it asks for `processing_statuses: unprocessed`, pushes `end_date` forward by as much as three months, and takes the result with the closest `check_date` as the run to stage. The tool whose bare call has this gap is `list_payrolls`.